**In Claude Managed Agents, I assumed my data file goes into the agent definition. Is that right? And how do I talk to the thing once it's running?**

Your data goes on the session, not on the agent. In Claude Managed Agents, the agent is the model, system prompt, tools, MCP servers, and skills, while the environment is a container template. Combining one agent with one environment gives you a session, which is the running instance.

Your application attaches data to that session as resources, such as an uploaded CSV. From there you drive the session with events, the messages exchanged between your application and the agent. You send events in, for example a user turn describing the task, and read the event stream back to see what the agent is doing.